**The prefix check on Claude Platform**

The prefix check is a comparison that Claude Platform runs on every request that sends thinking blocks back to a model with preserved thinking, such as Claude Opus 5.6 or Claude Sonnet 5.6. For each returned thinking block, it compares the block's prefix, meaning the content that came before the block when Claude produced it. That prefix has three parts: the `system` prompt, the `tools` definitions, and every earlier message in the conversation.